Whether an organization's blocked Microsoft Purview labels reach someone in an Office add-in depends on how that person signed in. A member using an account in the Claude organization is subject to the list in Claude for Excel, PowerPoint, Word, and Outlook. An add-in set up on Amazon Bedrock, a gateway, or another third-party platform is configured separately. This is how the add-ins handle sensitivity label blocking, a beta feature for Claude Enterprise plans.